A startup sells a tool that checks long chains of engineering calculations for bridge designs. Its developers built an eval suite, a set of test cases with scored answers, and ran it on Claude Opus 5.6. Even after they raised the effort, the hardest multi-step cases stayed below their target score.

That result is one of the two reasons to move to Claude Fable 5.2 on Claude Platform: evals on Claude Opus 5.6 at higher effort still fall short. The other reason is work that involves demanding reasoning or long-horizon agentic tasks from the outset. Claude Fable 5.2 is the most capable Claude model. The team switches by setting the request's model to `claude-fable-5-2` and rerunning the suite. They should budget for $8 per million input tokens (MTok) and $40 per million output tokens, twice the $4 and $20 charged for Claude Opus 5.6.